**I'm new to multi-segment videos and I'm worried that each clip will end up in a slightly different place. How does the QuickDesign skill keep the location the same?**

It uses what it calls a setting pin, a fixed phrase placed at the end of each segment's prompt. The QuickDesign skill's narrative-arc reference gives the form:

```
"in the same exact setting throughout — <scene tokens>"
```

The `<scene tokens>` placeholder is replaced with specific words describing the scene. According to the reference, this pin is what handles location continuity from one segment to the next. It works alongside the reference image, which the same guidance says locks identity, wardrobe, location aesthetic and lighting feel.